A smoke-test script for a museum audio-guide writer starts an agent run, then cuts the run's identifier out of the response with a fragile chain of `grep` and `sed`. Its author wants one clean value in a shell variable.

The `ant` CLI can do the extraction itself. In Claude Managed Agents, a session is created per task from an agent and an environment, and `ant beta:sessions create` starts one. Adding `--transform id -r` picks the `id` field with a GJSON path, so only the session ID is captured and `jq` is not needed for this step:

```sh
SID=$(ant beta:sessions create --agent "$AGENT_ID" --environment-id "$ENV_ID" --title "Task" --transform id -r)
```

`AGENT_ID` and `ENV_ID` hold the IDs of an existing agent and environment. The `beta:` prefix sets the right `anthropic-beta` header automatically. Application code that creates a session for every task belongs in an SDK; the CLI suits terminal checks like this one.